Site reliability engineer Viktor pipes input into a Claude Code command, and it stops at once with this message:

```text
Your organization's managed settings need your approval, which couldn't be asked for here. Run `claude` in a terminal and approve them, then run this command again.
```

He wants to know whether it left anything half done. It didn't: the command stopped before making any changes. His organization's server-managed settings include some that need his approval in Claude Code's security approval dialog. The command couldn't read from the keyboard, so it couldn't show that dialog, which can happen when a command's input is piped or redirected. Viktor runs `claude` in a terminal, approves the settings if the dialog appears, and then reruns the piped command.